Hoping the narrator will remember why it hid a key in the cellar, the author of a text-adventure game saves every thinking block, the reasoning Claude writes before its reply, and resends them all with each player move. The game calls Claude Haiku 4.5 through the Claude API.

Sending the blocks back is fine, and the author doesn't need to remove any. By default they won't carry the plan forward, though. Claude Haiku 4.5 keeps only the turn in progress, so when the player's next typed move arrives as a user message that isn't a tool result, the API processes the request as if the earlier blocks were never there. Claude Sonnet 4.5, Claude Opus 4.1, Claude Opus 4 and Claude Sonnet 4 do the same where platforms still serve them.

Earlier reasoning stays in context with thinking block clearing set to change the default, or on a model like Claude Opus 5.5, which keeps all earlier turns.